**Q: First week with tracing here. I found the user messages in `gen_ai.input.messages`, but where did my system prompt go?**

It has its own attribute. With Full content, the Claude API OpenTelemetry mode that includes model prompts and responses, the `anthropic.messages.create` server span splits a Messages API exchange across three attributes:

| Attribute | Holds |
|---|---|
| `gen_ai.system_instructions` | the system prompt |
| `gen_ai.input.messages` | the request's messages |
| `gen_ai.output.messages` | the response |

If the system prompt is missing there too, check whether `anthropic.content.truncated` is `true`. Request spans over the content limit drop the system prompt and the earliest messages first. The default Metadata only mode doesn't include prompts or responses at all.